One reply can quote a page your application loaded before the conversation began and also a page that a tool found mid-conversation. For a model such as `claude-opus-5-6` on the Claude Messages API, both count as citable material, because the two ways of supplying content may be mixed freely within a conversation. The shared mechanism is the `search_result` block, sent either as top-level content in a user message or as the output of a custom tool. Citations must be enabled on every such block. In Managed Agents, only the tool-result route is accepted.